**Version comparison in skill-creator**

Version comparison is a feature of the skill-creator plugin for Claude Code that runs a blind A/B test between two versions of the same skill. Its purpose is to confirm that an edit is an improvement before you commit it. This differs from the plugin's benchmark, which sets runs with the skill against runs without it, since here both sides have a version of the skill.